**Does the calendar skill in Facebook Posts Skills - Automations.app track who's responsible for each post, or just dates?**

It goes beyond dates. The facebook-post-content-calendar skill plans what the plugin's Claude marketplace listing calls a realistic organic Facebook Page calendar, and that plan includes four elements: themes, timing hypotheses, owners and dependencies. Owners cover the question of who is responsible, and dependencies are part of the plan as well. Timing appears as hypotheses rather than as settled answers. Like other skills in Facebook Posts Skills - Automations.app, this one is for organic Page posts only, and it is not for Ads, Reels or publishing, so it plans the calendar without posting anything.